`cache_control` is an optional property of tool definitions in the Claude API. It sets a prompt-cache breakpoint at the definition that carries it, and all tools support it. The client toolsets `computer_toolset_20260801` and `browser_toolset_20260801` each declare a fixed set of member tools in one entry, and for them the property goes on that entry, never inside the per-member `configs` object. In this browser use example it sits at the top level, beside `configs`:

```json
{
  "type": "browser_toolset_20260801",
  "configs": {
    "javascript_exec": { "enabled": true }
  },
  "cache_control": { "type": "ephemeral" }
}
```